**I thought Anthropic profiles were purely an `ant` CLI thing. Are they any use beyond that?**

They reach further. A profile is a named configuration file that both the Claude SDK and the `ant` CLI read. Claude Code and the Claude Agent SDK honor the same order for choosing the active profile: `ANTHROPIC_PROFILE`, then the name in `<config_dir>/active_config`, then `default`. A single Workload Identity Federation profile therefore authenticates all four tools, and Claude Code and the Agent SDK need no additional setup.

Profiles suit two jobs. You can ship federation parameters with your container image, since the profile's config file is non-secret. You can also switch between environments without changing code, for example by setting `ANTHROPIC_PROFILE=staging-profile`.